The running summary in the math-proof plugin's siege skill has four kinds of content, according to the plan brief that instructs the judge. It records what has been established, citing the result file that showed it (e.g. `round2_q3`); promising partial progress; dead ends, and why each is dead; and the open gaps standing between the current state and the goal. The brief also demands honesty, warning that "an overclaimed summary poisons every later round."